# Postmortem: a Go summarizer that broke twice on the same line

**Background.** A summarization job built on the Anthropic Go SDK was first written for Claude Opus 4.8 with no `Thinking` field in `MessageNewParams`. `Thinking` configures Claude's internal reasoning before it answers, and on Opus 4.7 and Opus 4.8 an unset field meant no thinking at all.

**First change.** The team moved to Claude Opus 5 and found that the same request now ran adaptive thinking, in which the model decides when and how much to reason. That is the Claude Opus 5 default for an unset field. To restore the old behavior they added:

```go
Thinking: anthropic.ThinkingConfigParamUnion{
    OfDisabled: &anthropic.ThinkingConfigDisabledParam{},
},
```

The request succeeded, because the job ran at the Claude Opus 5 default effort of `high`.

**First failure.** An engineer raised `Effort` (set under `OutputConfig`) to `xhigh`, and the API answered with a 400. Claude Opus 5 accepts `OfDisabled` only at `high` or lower; `xhigh` and `max` cannot be paired with it. The effort change was reverted.

**Second failure.** Switching the model to `claude-opus-5-6` brought the 400 back, and no effort level cleared it. Thinking is always on for Claude Opus 5.6, Claude Sonnet 5.6 and Claude Opus 5.5, and all three refuse `OfDisabled` at every effort.

**Fix.** The team deleted the `Thinking` line and now steers depth through `Effort`, lowering it where less reasoning is wanted.

**Follow-up.** The job had never set `Effort` explicitly, so the upgrade also moved its default from `high` on Claude Opus 5 to `medium`, the default on Claude Opus 5.6, Claude Sonnet 5.6 and Claude Opus 5.5.